**Q: All the Claude Code examples I've seen use `export`, but I work in PowerShell on Windows. What do I type there, and can I make it permanent?**

Windows PowerShell uses the `$env:` prefix. Assign the variable and then launch Claude Code in the same window:

```powershell
$env:API_TIMEOUT_MS = "1200000"
claude
```

That assignment covers only the current terminal session. For a value that is present in every session, run this command once:

```powershell
[Environment]::SetEnvironmentVariable("API_TIMEOUT_MS", "1200000", "User")
```

After running it, open a new terminal and start `claude` from there. Substitute the name and value of whichever Claude Code variable you need for `API_TIMEOUT_MS` and `1200000`.